At startup, a pet-adoption site's web server opens a generated JSON file to find its matching agent's ID. A teammate proposes adding that file to `.gitignore`, since a tool produced it.

Both habits cause trouble with Claude Managed Agents. The file is `claude-lock.json`, where `ant apply` records the IDs of the resources it created from definition files. Without it, the next `ant apply` creates duplicates, so it stays beside the definitions and is committed with them.

The running app should not depend on the lockfile, though. The developer copies the agent and environment IDs once into the app's config or env vars, adding the deployment ID if the agent is scheduled. Entries are keyed by the path that the plan printed:

```
resources["./agents/pet-match.md"].id
```

After that, the server reads its IDs from its own configuration on every run.